The full-featured plugin pattern in the plugin-structure skill (plugin-dev plugin, Anthropic's claude-plugins-official repository) is a complete Claude Code plugin containing all component types. Besides the manifest at `.claude-plugin/plugin.json`, it has `commands/` for user-facing commands, `agents/` for specialized subagents and `skills/` for auto-activating skills. Event handlers go in `hooks/`, which holds `hooks.json` and its own `scripts/` folder. External integrations are configured in `.mcp.json`, and a separate `scripts/` directory at the plugin root holds shared utilities.